# Two administrators talk through organizations and key reach

Priya had just joined the team that runs Claude Enterprise for her company, and she asked Tomas why his notes kept mentioning more than one organization.

**Tomas:** A Claude Enterprise organization usually has a parent organization above it. That parent can hold several organizations, called linked organizations. We have three, one per division.

**Priya:** If I get an Enterprise Admin API key made in one division, does it work on the other two?

**Tomas:** That depends on its scopes, meaning the permissions selected on the key. Most of them act only on the organization where the key was created. The exceptions come in three kinds: the Compliance API scopes, the group scopes, and the audit scope, `read:org_audit`. Those can reach further.

**Priya:** Why would groups be special?

**Tomas:** Because no single division owns them. A group belongs to the parent organization, and the linked organizations share it. `read:rbac_groups` and `write:rbac_groups` act on groups, so they act on something all three divisions have in common.

**Priya:** And the Compliance API scopes? Do they cover all three automatically?

**Tomas:** No. With a new key, it comes down to where you create it. At admin.claude.com, scopes like `read:compliance_org_data` reach all linked organizations. A new key created anywhere else doesn't get that reach. They also do nothing unless the Compliance API is on.

**Priya:** Could a division's organization owner set that up alone?

**Tomas:** An organization owner can select only Compliance API scopes, and only on a key for their own organization. Anything beyond that is a request to the primary owner, who can select any scope.